**Effort on Claude Platform**

Effort is a level that a developer chooses for each request on Claude Platform. It trades intelligence for latency and cost within a single model, so spend can come down while the model stays the same. Effort belongs to the tradeoff levers, which exchange cost for intelligence, and not to the free wins such as prompt caching. Levels include `low` and `medium`; in Anthropic's internal coding benchmark, `medium` was the default for Claude Opus 5.5.